A board game publisher is building a rules assistant on Claude. Its bookkeeper must update payment details but has no reason to touch API keys, while a freelance programmer needs the reverse.

Organization-level roles in a Claude Console organization handle this split. There are five:

| Role | What it permits |
| --- | --- |
| `user` | Playground |
| `claude_code_user` | Playground and Claude Code |
| `developer` | Playground and managing API keys |
| `billing` | Playground and managing billing details |
| `admin` | Everything above, plus managing users |

The bookkeeper gets `billing` and the freelancer gets `developer`. A designer who only tries prompts in the playground needs `user`, and one who also works in Claude Code needs `claude_code_user`. The person who manages these users holds `admin`.

This list describes Claude Console organizations only. Claude Enterprise organizations use a different set of roles, which includes owners and a primary owner.